**Q: Is Orderful's use of Claude Tag for analytics limited to chat answers?**

It goes further than that. Orderful, an EDI platform that connects companies with their trading partners, uses Claude Tag for both conversational analytics and full data builds, as described in Anthropic's November 2026 Claude Tag guide for startups. Anyone at Orderful can start with a question in Slack and end with a dashboard merged to production. The guide names a semantic layer as the key. That layer encodes the definitions and metrics the company has agreed on, so each answer and each build relies on the same definitions.